# Design note: rolling out Claude Code skills across an organization

**Background.** A Claude Code skill is a folder whose `SKILL.md` file gives Claude instructions. Its location controls its reach: a home directory covers one person's projects, a repository commit covers the people who work in that repository, and a plugin or managed settings can reach a whole team.

**Organization-wide skills go in managed settings.** An enterprise skill is saved at `.claude/skills/<skill-name>/SKILL.md` within the managed settings directory. Every user on a machine where the organization deploys it gets the skill, so coverage follows the deployment to machines.

**Cowork and cloud work uses account skills.** Skills enabled for a person's claude.ai account load in Cowork sessions and cloud sessions. They also load in Claude Code terminal sessions, provided that the person signs in with that account.

**One naming rule follows from account skills.** Claude Code stores skills downloaded from claude.ai in `~/.claude/skills/synced/`. For that reason no authored skill folder may be called `synced`, `Synced`, or any other capitalization. Claude Code skips such a folder in the enterprise location, and in the personal and project locations as well.

**Administrators decide on skills-directory plugins.** A developer can add `.claude-plugin/plugin.json` to a personal or project skill folder, and Claude Code can then load it as a plugin called `<name>@skills-dir` that brings its own agents, hooks, and MCP servers. This works only if the administrator hasn't blocked skills-directory plugins. For a folder in a project's `.claude/skills/`, the user must also have accepted the workspace trust dialog.